**A verbatim answer today, a blended preview next month**

In a fantasy football app, players paste a link to an injury report and see Claude's summary exactly as the Claude API returned it. Next month the team plans to rewrite those summaries and merge them with its own player rankings. The developer wonders whether links back to the original articles are needed in either version.

For the web fetch tool, which retrieves the linked page, the two cases differ. Output displayed directly to end users should include citations to the original source. Output that the app modifies before display, whether by reprocessing it or by combining it with its own material, should show citations as appropriate, a decision made in consultation with the company's legal team.

Web fetch citations are off by default, so the Messages API tool definition turns them on:

```json
{
  "type": "web_fetch_20250910",
  "name": "web_fetch",
  "citations": { "enabled": true }
}
```